**Data-split structures for eval hill-climbing**

Hill-climbing, the loop of changing a Claude-powered app and re-scoring it on a fixed eval, can divide its cases in three ways:

| Structure | When it fits |
|---|---|
| Train / test | The default |
| No split | A small set, or a cross-case metric such as pairwise ordering or ranking |
| Train / validation / test | Optional, for large sets of about 150 or more cases |

For most evals, the third structure brings extra bookkeeping that isn't worth it.